**Keeping Claude Code on the same model as new versions ship**

The version behind a Claude Code alias such as `opus` changes over time, so the alias alone won't hold you on one release. To stay on a fixed version, name it in full, for example `claude-opus-5-5`, instead of using the alias. If you'd rather keep typing `opus`, set the alias's environment variable, `ANTHROPIC_DEFAULT_OPUS_MODEL`, to pin the version it uses.

```text
/model claude-opus-5-5
```